**Postmortem: a default deployment setting and three symptoms on Claude in Microsoft Foundry**

**Background.** An assistant ran on a Claude Sonnet 5.5 deployment in Microsoft Foundry that was Hosted on Anthropic. An engineer added a second deployment, named `assistant-v2`, through **Default settings** in the Foundry portal. For models offered under both hosting options, that path configures the deployment as Hosted on Azure. Traffic moved when the application began sending `assistant-v2` as `model`, since on Foundry that parameter names a deployment. It equals the model ID only when the default name is kept.

**Symptom 1: errors.** Requests using code execution or the Files API returned `400 Bad Request`. Azure-hosted deployments return this error by design for those two features, for Agent Skills, for programmatic tool calling, and for web search and web fetch versions later than `web_search_20250305` and `web_fetch_20250910`.

**Symptom 2: reduced web tools.** Falling back to those two basic versions cleared the web tool errors, but dynamic filtering, response inclusion, and cache bypass were no longer available. Azure hosting supports only the basic versions.

**Symptom 3: no error at all.** Images from MCP tools were replaced with text, and the requests still succeeded, so no alert fired.

**A misleading signal.** Claude Code sessions against the new deployment gave no warning of the problem. Claude Code detects Azure-hosted deployments and adapts its feature set on its own.

**Fix.** The team pointed `model` back at the name of the Anthropic-hosted deployment, where these features are available. Both deployments were in one Foundry resource, so the endpoint URL and authentication stayed the same.